**Worked example: an ambiguous request meets plan-zoom-product**

Suppose a developer working with the Zoom plugin, a partner-built Claude plugin in the anthropics/knowledge-work-plugins repository, writes: "I want video in my app." This is a job for the plugin's `plan-zoom-product` skill, which chooses the right Zoom building surface for a use case and lays out the tradeoffs. The surfaces it weighs for a given product idea or integration goal are the Zoom REST API, Webhooks, WebSockets, Meeting SDK, Video SDK, Zoom Apps SDK, Phone, Contact Center and MCP.

The request could mean embedded meetings or it could mean custom video, and the skill treats those as separate kinds of problem. For an ambiguous request like this one, the instruction reads: "ask one short clarifier before locking the recommendation." Claude might therefore ask a single question, such as whether the developer wants to embed Zoom meetings or build a custom video experience.

With the answer in hand, Claude writes a response in the five parts that the skill defines:

- Recommended Zoom surface
- Supporting components required
- Key tradeoffs and constraints
- Suggested implementation sequence
- Relevant skill links for the next step

The skill separately names three related skills: `start`, `choose-zoom-approach` and `design-mcp-workflow`. If an unfamiliar placeholder turns up along the way, or there is a need to check which tools are connected, `plan-zoom-product` points to `CONNECTORS.md`.